A Claude Managed Agents (beta) session plays the part of a state machine: it tracks progress, while events drive the actual execution. This division explains what a bare create request does. Without `initial_events`, the optional array of events sent at creation, the request registers the session and starts no work. The agent begins on a task only after the session receives a user event, such as a `user.message`.